Server-side fallback is a beta feature that retries a request refused by Claude Opus 5.6 on another model. On a supported platform, send the `server-side-fallback-2026-07-01` beta header and set `fallbacks` (`Fallbacks` in C# and Go). The value is either a list of permitted models, drawn from `claude-opus-5-5`, `claude-opus-5`, and `claude-opus-4-8`, or `"default"`. Under `"default"`, the category of the refusal determines the model. A category without a default model leaves the refusal standing.